The Discord Developer Portal is where setup of the Discord plugin for Claude Code begins. There the user creates an application and a bot, then goes to Privileged Gateway Intents on the Bot page and enables Message Content Intent. Without that intent, the bot receives messages with empty content. On the same Bot page, pressing Reset Token generates the bot token, which should be copied because it is shown only once.